# How to Prepare Before Enabling the CoCounsel Legal Connector in Claude

These steps apply to anyone about to add the Thomson Reuters CoCounsel Legal connector to Claude on behalf of an organization.

**Step 1: Confirm eligibility.** You need a Thomson Reuters Account and a CoCounsel Legal license, and you must already have switched to the next generation of CoCounsel.

**Step 2: Read both governing documents.** One is your organization's agreement with Thomson Reuters for CoCounsel Legal, called the "Agreement." The other is the set of terms on the connector's marketplace listing page, called the "Usage Terms." Together they govern use of the connector.

**Step 3: Decide on acceptance first.** Installing, enabling, or using the connector each counts as accepting the terms for your organization. If you do not accept them, do not use the connector.

**Step 4: Account for pilot status.** The connector is offered as a pilot. It may be modified, suspended, or withdrawn at any time, in whole or in part, and without notice.

**Step 5: Configure the connected environment.** The Usage Terms prohibit passing Thomson Reuters content to another Professional AI Tool (a third-party application or service whose primary purpose is AI-based legal, audit, tax, compliance, or accounting research, analysis, drafting, summarization, automation, or similar tasks). They make you responsible for setting up your environment so that the content is not routed or exposed to any such tool. That responsibility includes not relying on an "always allow" or "auto-approve" setting that would permit the exposure.